**Q: I heard Claude Enterprise got some way to break down spend by cost code. What was announced, and when?**

The feature is called project tags, and Anthropic's Claude changelog announced it on November 6, 2026, as a beta for the Enterprise account type. An organization tags its Claude projects with its own charge codes or client-matter numbers, and it can then see most project spend grouped by tag. The word "most" matters: the announcement does not claim to capture every dollar, because some products, such as the Claude API and Claude in Slack, fall outside the tagging. The changelog entry is titled "Project tags show Claude Enterprise spend by cost code."